Wider employee access to Claude Code was the subject of a Nov 9, 2026 entry in Anthropic's enterprise announcements, the listing that follows how enterprises and partners adopt and build with Claude. The entry reported an expansion of the product to more employees across one firm, and that firm was JPMorganChase.